**I figure I need to switch on project MCP servers myself in the settings I pass to the Claude Code Base Action, or they'll stay off. Correct?**

That step isn't needed. The Claude Code Base Action (`anthropics/claude-code-base-action`) always sets the Claude Code setting `enableAllProjectMcpServers` to `true`. The README gives the reason in a note: the action does this "to ensure MCP servers work correctly." The action sets the value itself, so you don't have to add it to your settings file or inline settings JSON.

Keep in mind that the action does not enforce any trust boundaries on its own. Claude Code reads project-level configuration such as `.mcp.json` from the working directory, and the caller is responsible for making sure that directory and the prompt are trusted.